**I assumed an account-wide retention setting on `bedrock-mantle` wins over whatever a project has. True?**

It's the reverse: a mode set on a project overrides the account's mode. To offer zero data retention (ZDR) to end customers through Amazon Bedrock's `bedrock-mantle` endpoint, you therefore make two kinds of change. First, send the request under "Set account-wide data retention in a specific Region" in AWS's data retention guide, giving `none` as the mode. Second, change every project that carries its own mode.

Do this per AWS region and only in accounts that have ZDR. If the account or project serves Claude Fable, leave the mode alone, because `none` can block Claude Fable, and contact your Anthropic account team. For Enterprise Frontier Safeguards setups, ask the team before changing anything.